**When the model asks for a file that doesn't exist, should my tool code throw? Curious how Anthropic's example handles it.**

The Python tool executor in the Claude Cookbook context engineering example (March 20, 2026) does not raise exceptions for these cases. `execute_research_tool` dispatches on the tool name and returns errors as ordinary result strings. A missing file produces a message that also lists the valid paths:

```python
if content is None:
    return f"Error: '{path}' not found. Available: {', '.join(CORPUS.keys())}"
```

Here `CORPUS` is the dict of documents that `read_file` serves from. Two other failures follow the same pattern. Calling `search_files` with an empty query returns "Error: query is required.", and a tool name the executor does not recognize returns `f"Error: unknown tool '{name}'"`. A search that merely finds nothing returns "No matches for" followed by the query.